Nothing is written to the product catalog until the user confirms it: this is the safeguard that Merchkit claims for its Claude plugin. The user first sees a preview of the exact change, and the change applies only after confirmation. According to Merchkit's Claude marketplace listing, this preview step holds for every one of its write tools.